**Who approves a GitHub tool that makes a change**

When Claude calls a GitHub connector tool that changes something in Claude Desktop on 3P (third-party), the default is for a person to approve it. Approval is given for each call, and outside Code it can be given for a whole task. In a task that runs in Auto mode, the safety check decides instead of the person. An administrator alters the per-call or per-task default with `toolPolicy`.